By default, running `/copy` in Claude Code on a response with code blocks or blockquotes brings up a picker that asks whether you want a single block or the whole response. If the whole response is always what you want, the picker can be removed by adding this to `~/.claude.json`:

```json
{
  "copyFullResponse": true
}
```

The Boolean is `copyFullResponse`. It starts out `false` and has no effect in `settings.json`.